Fewer approval prompts for Claude Code's sandboxed shell commands come from the sandbox mode called auto-allow. The tradeoff is that commands can change or delete files unprompted wherever the sandbox lets them write, and a script they leave there may run unsandboxed later, for instance if you run it yourself. Some commands can still prompt, such as ones matching an ask rule like `Bash(git push *)`, and from v2.1.345 auto-allow approves nothing in auto mode. Configuring it in `~/.claude/settings.json` takes two keys, `sandbox.enabled` and `sandbox.autoAllowBashIfSandboxed`, both `true`.

```json
{"sandbox": {"enabled": true, "autoAllowBashIfSandboxed": true}}
```